**Q: I've opened an Allotrope ASM file and I'm lost in the nesting. Where do the actual measurements live?**

They sit several levels down. According to the schema overview in the instrument-data-to-allotrope skill of Anthropic's bio-research plugin, the data in an Allotrope Simple Model (ASM) file is held under a `<technique>-aggregate-document` key, where `<technique>` is a placeholder for the technique name. That object contains a `device-system-document` and a `<technique>-document` array. Each entry in the array has a `measurement-aggregate-document`, and inside that is the `measurement-document` array.

```json
"<technique>-aggregate-document": {
  "device-system-document": { ... },
  "<technique>-document": [
    {
      "measurement-aggregate-document": {
        "measurement-document": [ ... ]
      }
    }
  ]
}
```